**Overheard at a planning session: "Why does our footprint keep growing?"**

Two administrators at a Claude Enterprise organization were comparing last month's channel list from the Claude Tag API (beta) with this month's.

**Lena:** We turned on read-only mode so that manual changes in claude.ai and Slack would be refused. I count more channels now.

**Tomas:** It refuses some changes. Setting a channel up in claude.ai's administrative settings is one of them. A channel can still get set up as a side effect, and then the API lists it.

**Lena:** A side effect of what?

**Tomas:** Someone uses Claude there for the first time, saves an allowed setting on it, or adds Claude to it in Slack. That last one doesn't apply where Claude is off.

**Lena:** So where Claude is off, adding it does nothing.

**Tomas:** Except in Slack Connect channels, the ones shared with another organization. If Claude can't confirm that a full member of our organization added it, the channel can be set up even with Claude off. It then stores the guest policy `restrict`.

**Lena:** Some of these channels are in a workspace I've never seen in Claude Tag.

**Tomas:** Is it part of our Enterprise Grid? The first use of Claude in a Grid workspace sets that workspace up automatically, and that's allowed. What you can't do is add a workspace of a connected Grid by hand.

**Lena:** And if it's outside the Grid?

**Tomas:** Then ask the owners. An organization owner can make a new connection to a workspace or Grid while the mode is on.

**Lena:** I'll have the sync job expect new channels and workspaces instead of failing on them.